A marketplace source in Claude Code is the object that says where to fetch a plugin marketplace's `marketplace.json` file. It comes into being in one of two ways. You can write it in settings, where `source` values are used in `extraKnownMarketplaces`, `strictKnownMarketplaces`, and `blockedMarketplaces`. Alternatively, Claude Code builds it for you when you run:

```bash
claude plugin marketplace add
```